# Worked Example: Steering a Bug Fix in Claude Code

This example follows one Claude Code session from the first prompt through two kinds of interruption.

**The opening prompt.** A developer writes to Claude the way she would brief a capable colleague, with context and direction:

```text
The checkout flow is broken for users with expired cards.
The relevant code is in src/payments/. Can you investigate and fix it?
```

She names the symptom and the directory. She does not list files to read or commands to run, because Claude works those out.

**A correction without stopping.** While Claude is running tool calls, she thinks of a detail that it should know. She types it and presses `Enter`. The message appears in the conversation as queued, and Claude keeps going. As soon as the running tool calls finish, Claude reads the message within the same turn and adjusts before taking its next step.

**An immediate stop.** Later she sees Claude start a command that she doesn't want to run, so she presses `Esc`. The running tool call is canceled, and Claude waits for her next instruction. Had she left messages in the queue, Claude Code would have sent them next instead.

**A first attempt that misses.** Suppose the fix turns out to be wrong. She has no need to start over, since Claude Code is conversational. She says what is off, and Claude changes its approach. A shorter exchange shows the same pattern: "Fix the login bug" is followed by "That's not quite right. The issue is in the session handling."